Jonah, a Node developer at a podcast studio, is wiring up sign-in for a Zoom App and has stalled on the random values. He is unsure how long they should be, which hash to use, and how to encode the result.

The Express backend in the In-Client OAuth example from the Zoom plugin (zoom-apps-sdk skill, in Anthropic's knowledge-work-plugins repository) generates three values with Node's `crypto` module:

```javascript
const verifier = crypto.randomBytes(32).toString('hex');
const challenge = crypto.createHash('sha256')
  .update(verifier)
  .digest('base64url');
const state = crypto.randomBytes(16).toString('hex');
```

The PKCE verifier is 32 random bytes written as hex. The challenge is the SHA-256 hash of that verifier, encoded as `base64url`. The state is a separate value of 16 random bytes, also in hex, which the backend later checks when the code comes back. All three are created in the `GET /api/auth/challenge` route.